A content librarian wants an overall catalogue of her organization's videos in Zoom. Her developer's first idea is to loop over every channel and every playlist and merge the results, and he asks whether a more direct call exists.

One does in the Zoom Video Management API. The endpoint inventory in the Zoom plugin for Claude, a partner-built plugin in Anthropic's knowledge-work-plugins repository, includes an operation summarized as "List all videos":

```
GET /video_management/videos
```

Its operation ID is `ListAllVideos`, and it belongs to the Videos tag. The path contains no `{channelId}` or `{playlistId}`, unlike `ListChannelVideos` and `ListPlaylistVideos`, which list the videos of one channel or one playlist. GET is the only method that the inventory shows for this path. The request goes to the base URL `https://api.zoom.us/v2`, and the exact scopes should be checked on Zoom API Hub first.